**A placement mistake to avoid in Claude Code plugins**

Putting `commands/`, `agents/`, `skills/` or `hooks/` in the same folder as the manifest breaks a critical rule of Claude Code plugin structure. All four component directories belong at the root of the plugin. The manifest follows the opposite requirement: `plugin.json` cannot sit at the root and has to be one level down, in its dedicated directory. That directory is named `.claude-plugin/`, which gives the manifest the path `.claude-plugin/plugin.json`. Both requirements are marked MUST in the `plugin-structure` skill of Anthropic's plugin-dev plugin.